A developer automating invoice entry in a desktop accounting program captures the whole monitor at native resolution and returns the image to Claude. She expects the service to shrink it, but the request fails with a validation error.

Her integration uses the computer use tool on the Claude API, declared as `{"type": "computer_toolset_20260801"}`. This toolset has no setting for display dimensions, and the API never downscales the images her application sends back. Any image in a `tool_result` block that exceeds the model's image size limits is rejected.

The fix belongs in her own code: every image must already fit the limits when it leaves her application. That rule covers full screenshots and also the images returned for the `zoom` member, which Claude uses to inspect a region at full resolution.